Four small conveniences sit in the code of a florist's order-tracking bot on Claude Sonnet 5.5: the time is added to the prompt, today's date goes into a tool description, a brevity nudge is injected and later stripped, and old turns are cut. The developer wonders which of them rewrite history.

All four do. Under preserved thinking on Claude Sonnet 5.5, editing the system prompt, tools or earlier messages invalidates the `thinking` blocks after the edit. Running the migration script `prefix_diff.py` on captured requests exposes each one in an attribution line:

```text
system[0] changed at char 53: "... Be concise." -> "... Be concise. Current time: 2026-09-02T15:04:05Z."
tools: lookup_order description changed at char 23: "...order by id." -> "...order by id. Today is 2026-09-02."
messages[2] (user) content[1] (text) removed: {"text":"<reminder>Answer in one sentenc...
messages[1..2] removed (assistant, user)
```

In order, these are the timestamp, the dated tool description, the removed reminder block and the dropped messages.